An OIDC federation rule can filter tokens by subject and by audience. A subject matcher such as "repo:acme/*" works as a prefix match on the token's `sub` claim because of the trailing `*`. Without that ending the comparison is exact, and leaving the value empty accepts any subject. In the Claude API's compliance feed at `GET /v1/compliance/activities`, the `platform_federation_rule_created` activity shows this matcher in the optional `match_subject_prefix` field. The audience, when the rule was given one, goes in the optional `match_audience` field.